The first prototype of a veterinary clinic's appointment-notes helper tries to start a conversation by handing over nothing but a workspace, and the developer wonders where the assistant's identity is supposed to come from.

In Claude Managed Agents, it comes from an agent: a persisted, versioned object holding the model, system prompt and tools. A session, which is one stateful interaction, cannot exist without one, because sessions reference a pre-created agent by ID. The order is therefore fixed. In the TypeScript SDK, call `client.beta.agents.create()` first, keep the returned `agent.id`, and then call `client.beta.sessions.create()` with that ID and an environment ID (the environment being the template for the container where tools run).

Because the agent is reusable, the clinic's app does not need a fresh one for every appointment. It creates the agent once and starts as many sessions against it as it needs.